**At what point does Managed Agents validate the agent/advisor model combination? Only when I save the agent, right?**

There are three checkpoints. Claude Managed Agents (beta) checks that the agent's model may pair with its advisor, the model it consults mid-turn for guidance, at each of these moments:

- **Saving the agent:** an invalid pairing is rejected with a 400 validation error.
- **Creating a session:** an invalid pairing is rejected again with a 400 validation error.
- **Starting a consultation:** if the pairing is no longer valid, that consultation fails and the session continues.

A successful save therefore doesn't rule out an error at session creation. A valid pair needs an advisor that meets the minimum capability level and is at least as capable as the agent's model. Advisor models are not available on Amazon Bedrock.